A design agency's operations manager approved one plugin marketplace for the team's Claude Code installs. She now wonders whether that list also governs mods, the plugins that run code inside Claude Code, and whether it stops them from calling outside websites.

It governs installation. A mod is a plugin, so the settings that restrict what users can install, such as `strictKnownMarketplaces`, decide whether a mod can be installed at all.

It doesn't govern what an allowed mod does. Restricting plugins means fewer mods load, but those she permits can still make network requests with the mods API method `$.http.fetch`. To stop those requests for every mod users install, she would set `allowManagedModsOnly` on the built-in guard in managed settings, or hook `http.fetch` in a policy mod of her own and refuse requests from users' mods, with a `.catch` handler that refuses too.